Three requests land on the Slack administrator of a news publisher in one week. An editor says Claude acts oddly in the sports channel and nobody knows why. An engineer asks where access to the publishing system has been granted. A director wants a report on how Claude is set up in every channel.

Each is a reason to audit Claude Tag settings with the Claude Tag API, which is in beta for Claude Enterprise organizations only.

- **Unexplained behavior in one channel:** read the channel with `include_inherited` set to `true` to see the settings that apply and where each comes from.
- **Access to a sensitive system:** list the targets, meaning the channel and workspace attachments, of the Bundle that holds it. A Bundle is a named set of access such as connectors and repositories.
- **A report on every channel:** list workspaces, channels, Bundles and targets, then check claude.ai for what the lists omit.